# Glossary: data retention terms for Claude Opus 5.6

These terms decide whether an organization's Messages API traffic can move to Claude Opus 5.6 (`claude-opus-5-6`).

**30-day data retention.** Claude Opus 5.6 requires it. The one exception is an organization that is eligible to use the model with zero data retention.

**Covered Model.** Claude Opus 5.6 is one. Claude Opus 5.5, 5, 4.8, 4.7, 4.6, 4.5 and 4.1 are not, and neither are Claude Sonnet 5, 5.5 and 5.6. For code coming from any of them, the retention requirement is a breaking change.

**Standard data retention.** An organization on this arrangement changes nothing about retention to call Claude Opus 5.6.

**ZDR.** The abbreviation stands for zero data retention. For this model, ZDR arrangements fall into the two groups defined next.

**Enterprise Frontier Safeguards ZDR.** An organization with this arrangement can use Claude Opus 5.6 under it.

**Legacy ZDR.** The name covers every ZDR arrangement other than Enterprise Frontier Safeguards ZDR. Not every organization on Legacy ZDR can use Claude Opus 5.6 under it, and some need approval or must accept terms first. Check eligibility before moving traffic.

**Workspace retention setting.** When Legacy ZDR doesn't cover Claude Opus 5.6, an organization can enable 30-day retention for a workspace and call the model from that workspace. The setting applies to everything in the workspace. Any workload that needs Legacy ZDR therefore stays in a separate workspace and runs on a model that doesn't require retention.